Sending user profile IDs is a linking purpose with its own follow-up in Anthropic's Verification Portal. You link from the Anthropic organization that creates your user profiles, and when the link is complete, you tell your Anthropic account team which accounts or projects you linked. That message is the task that remains after you click **Verify** and **Done** and the status shows **Linked**.